Leila upgraded her Go integration expecting to read and record policy attestations on her users' profiles, but calling the beta user profiles resource with default settings is not enough. She also needs a way to take an attestation back.

As of version 2.19.0 of the Anthropic Go SDK (anthropic-sdk-go), released on 2026-12-07, the beta user profiles resource no longer sent a beta value by default. Reading or writing `policy_attestations` required passing this beta value explicitly:

```
platform-efs-attestation-2026-11-05
```

Each value in `policy_attestations` was an object, or null to withdraw it, so Leila withdraws an attestation by writing null. The eligibility list methods (list, retrieve, download) were the exception: they sent that beta value themselves, so her calls to them need no added value.